A developer connecting a museum's collections database to Claude has a good connection and no handshake errors, yet the tool call fails and the log shows `404`.

The remaining point to check in a Claude Enterprise MCP tunnel is the proxy's routing to your MCP server. The proxy logs one of two things: `request completed` with your server's status, or one of the proxy errors, whose troubleshooting cases cover `421` and redirects. On Docker Compose, read the log from the deployment directory:

```bash
docker compose logs --since 15m mcp-proxy
```

A `404` can mean a wrong path in the connector URL, so the developer compares that URL's path with the one the server expects. On a research preview tunnel in claude.ai, this guidance applies only on release 3.0.0 or later.